The intake interview run by `/ai-governance-legal:matter-workspace new <slug>`, in the ai-governance-legal plugin of Anthropic's claude-for-legal repository, collects seven items:

- the client, meaning the party represented, or the internal business unit if in-house
- the counterparty, which may be multiple
- the matter type
- the confidentiality level
- key facts, in 2–5 sentences
- matter-specific overrides to the practice playbook
- related matters, given as slugs (matter identifiers)